The connect token and setup token of a departing Claude Enterprise MCP tunnel install are revoked by an Owner (Owner or Primary Owner), who finds them by name on the tunnel's page. This covers the install's own connect token and any setup token that it got. A connect token shared with another install is handled differently: keep it through the removal, and replace it on the other install after the last step.